An e-commerce team lets an agent refactor its checkout service overnight, and the agent now runs on Claude Fable 5.2. The engineer reading the morning logs has thousands of lines and no checklist for them.

During a migration to Claude Fable 5.2, the advice is to run the longest agentic tasks available and note five behaviors:

1. The model stops early, ending a turn before the work is done.
2. It asks for approvals that it doesn't need.
3. It goes quiet during a long turn.
4. It delegates more than the task needs, for example by starting extra subagents.
5. It adds to existing code where a restructure was wanted.

The engineer marks each place in the checkout logs where one of these appears. Those notes decide which prompt changes to try afterward, each added singly and measured for its effect and token cost.